A sixth-grade science teacher has eight students who fall behind whenever the class runs an experiment, and she wonders whether the kind thing is to make their version easy enough that nobody gets stuck. Anthropic's `k12-lesson-differentiation` skill, published in the GitHub repository anthropics/k12-teacher-skills, answers this in rule R4 of its science reference. The skill adapts one lesson into below, at and above proficiency-level tiers, and R4 governs the supports, called scaffolds, for the Below tier.

Its stated goal is "to preserve productive struggle through sensemaking, not eliminate it." Scaffolds carry students through the inquiry rather than around it, and below-level students are never routed away from the investigation. For her class, those eight students run the same experiment as everyone else, with supports that help them make sense of what they observe while the thinking stays theirs.